**Who acts next? A triage sheet for linked billing failures**

Linked billing (Claude Platform OAuth, beta) lets an app bill Claude API requests to a customer's Claude organization. Sorting a failure by who can resolve it saves a round of messages.

**You, in the Claude Console.** The code exchange returns `unauthorized_client`.
- With `the client is not registered for this grant` as the `error_description`, the app lacks an operator service account. Choose one.
- With a description that names a workspace problem, choose a default workspace that isn't archived and that has the operator service account as a member. The built-in workspace named **Default** is one example.

**You, in your code.** The connection status reads `connected`, but requests get 403 `user_profile_billing_not_authorized`.
- If the code exchange happened less than about 10 seconds ago, wait until that time has passed and send the request once more.
- If the request carries an earlier connection's access token, use the new connection's token.

**The customer, by approving.**
- The person returned to your product without a callback. They may have closed the approval page, or the `request_uri` may have passed its 10-minute limit or been used already; in those last two cases the page shows an error and doesn't redirect. You can't tell which happened, so send them to approve with a new pushed authorization request.
- The status reads `disconnected` and your User profiles page shows the profile as **Unlinked**. Read `last_revoked_reason.type` for the reason. Requests billed to that profile get the 403 until the customer links again, and only `bill_to: "self"`, which bills you, is possible meanwhile.

**Anthropic.** The request is correct, the status is `connected`, and neither a new connection nor an old token explains the 403. Send a refused request's ID to Anthropic support or your Anthropic account team.